After `client.messages.create(...)` returns, a Python program usually wants Claude's answer as a plain string. The Claude Messages API delivers it inside `response.content`, a list in which every block has a `type`. Filter for blocks of type `"text"`, take the first, and fall back to an empty string if the list has none:

```python
text = next((b.text for b in response.content if b.type == "text"), "")
print(f"A: {text}")
```

Only the first text block is captured this way. To print all of them, loop over `response.content` and apply the same type test to each block.